An administrator at a biotech startup pushed a tiny MDM (mobile device management) profile for Claude Desktop containing one key, `disableConnectorSignInInApp`, which makes connector sign-ins finish in the browser and requires version 2.26454.0 or later. Afterwards a lab manager reports that her own value for `disableAutoUpdates` no longer has any effect.

That result is expected on Team or Enterprise plans that use system policies. If the MDM profile holds only app-behavior keys like `disableConnectorSignInInApp`, a value for another one, such as `disableAutoUpdates`, is ignored when it comes from a user or from a bootstrap server.

The fix is to put all the keys the organization uses in the profile. Here the administrator adds `disableAutoUpdates` next to `disableConnectorSignInInApp` and redeploys. If the policy template doesn't list `disableConnectorSignInInApp`, that key has to be added by hand.